A word that shows up on a student page without any lesson phase teaching it signals a gap in the lesson itself. Terms earn a place on the plan's list, with student-friendly definitions, only because a phase teaches them through something concrete. Likely misconceptions are capped at 3 entries, and each one states What students think, Why it persists and the Teacher move. Both rules belong to Anthropic's `k12-lesson-plan-creation` skill, where they govern the Vocabulary and "Anticipated student ideas & misconceptions" sections of a science plan.